**An API key was hardcoded in a tool description. Which thinking blocks go?**

*It sat in `tools` for the whole Claude conversation. Only the recent blocks, or more?*

All of them. Cleanup has two steps. First, remove the secret everywhere: every message and summary that holds it, plus `system` and `tools`. If a compaction block contains it, delete that block and start from your own summary.

Second, delete `thinking` and `redacted_thinking` blocks. For text that appeared in a message, that means every block after its first appearance. For text in `system` or `tools`, as in your case, it means every block. The same procedure covers personal data you must delete. You lose earlier reasoning, and that is the intended order: safety and privacy come before preserving thinking.